A weekly spend report for a crossword-hint service adds up every token figure found in its Claude API traces. The total seems to grow with the depth of each trace more than with traffic.

The cause is that a request's tokens can appear on several of its OpenTelemetry spans, the steps in a trace, so summing over all of them overcounts. To count each token once from spans that the API emits, the report should sum `gen_ai.usage.input_tokens` and `gen_ai.usage.output_tokens` on only these span names:

```text
anthropic.model_request
anthropic.compaction
anthropic.session.outcome_evaluation
```

The Anthropic SDK's `anthropic.messages.create` spans of kind `CLIENT` are counted only for requests that have no API spans. Input tokens already include prompt cache reads and writes, so the cache attributes stay out of the sum.